# Git over SSH to Azure DevOps and AWS CodeCommit in Claude Desktop

Claude Desktop runs commands such as `curl`, `git`, and `ssh` while it works in chats and tasks. An upcoming security change makes those commands, when Claude runs them there, stop connecting to HTTPS and SSH servers that support only older encryption methods, such as finite field Diffie-Hellman key exchange or DSA keys. The change applies to Claude for Government and to Claude Desktop on third-party (3P), and administrators should be ready by January 4, 2027. That date replaces any other date shown in the in-app notice or the changelog.

Two hosted Git services need their own handling. In chats and tasks, Git over SSH will stop working with Azure DevOps and with AWS CodeCommit. For these services the remedy is a change of protocol on the user's side, from SSH to HTTPS.

Someone who works with Azure DevOps does two things: sets up HTTPS credentials for Azure DevOps, and changes the remote of each clone to the repository's `https://` URL. A remote is the address that a local clone uses to reach the hosted repository, so every clone has to be updated separately.

AWS CodeCommit users follow the same pattern. They create HTTPS credentials for CodeCommit, then point each clone's remote at the `https://` URL of its repository.

The app announces the broader change with the notice "Claude may stop connecting to some older servers." On 3P with the Enterprise Admin Console, users don't see that notice, but the change applies to them as well. Hosts for SSH remote sessions are covered by a separate notice with different requirements and dates.